**Mods and tool approval in Claude Desktop**

A mod is code that a plugin runs inside Claude Code. In Claude Desktop on 3P (third-party deployments), approval prompts and the safety classifier's review in Auto mode cover calls that Claude makes, and Claude Code gives neither to a mod's call. A mod can therefore call a tool with no policy entry, or one set to `"allow"`, without the user's approval. To stop those calls, set the tool to `"ask"` or `"blocked"` in the server's `toolPolicy`, as with this placeholder name:

```json
"toolPolicy": { "example_tool": "blocked" }
```